# Planning note: what to reuse when an Anthropic organization is replaced

**Situation.** A company deleted one Anthropic organization and created another. The old one had an Amazon S3 bucket as customer-owned storage under Enterprise Frontier Safeguards (beta). This note sorts what the new organization can expect when it registers External Storage through the Admin API.

**The AWS account can stay.** If activation returns `failed_checks` with one object whose `check` is `already_registered`, either another Anthropic organization used part of the setup or the bucket name is taken in a different AWS account. External Storage of a deleted organization can still count as such a use. Where another organization has used the account, confirm that Anthropic's setup file for this bucket was deployed, then call activate again.

**The bucket name, key and roles might not.** Should the check fail again, or should it turn out that no other organization ever used the account, the plan is a new bucket name with a key and roles of its own. A second identical failure on that new bucket gets reported to the Anthropic account team.

**Old-style role names shouldn't be copied.** A new bucket whose IAM roles have fixed names, such as `anthropic-efs-ingest`, fails with a first `message` beginning "Anthropic could not assume the verify role". The repair is to delete that External Storage, register a new bucket name and use the setup file. If names aren't the cause, check next that the setup came from the file, and last whether an AWS organization policy blocks Anthropic.

**Attach can raise the check again.** `already_registered` for `safeguards_storage` follows the steps above, while for `transcripts_storage` it needs the account team. With fixed role names, a failure at attach can also mean that another organization has used the AWS account.